Traditional software is made for people working through web interfaces. In Anthropic's account, a second interface built for AI to use alongside it makes applications AI-native and their integrations with models more reliable. Anthropic adds that agents able to run complex, multi-step workflows on their own become more practical as more applications adopt the standard behind that interface. The standard, which Anthropic labels "a foundational protocol for agents," is the Model Context Protocol (MCP).